**Q: Half my team writes "k8s" and the other half writes "Kubernetes." My understanding is that the enterprise-search plugin is supposed to try both names. True?**

True, and that case is the very example used by the search-strategy skill in Anthropic's enterprise-search plugin (anthropics/knowledge-work-plugins). The skill tells Claude to generate multiple query variants when a topic might be referred to in different ways:

```
User: "Kubernetes setup"
Queries: "Kubernetes", "k8s", "cluster", "container orchestration"
```

The one request becomes four queries: the full name, the short form, and two related terms. This instruction belongs to the third step of query decomposition, where targeted sub-queries are created for each available source.